**Briefing: how raw Zoom video reaches an app on four platforms**

This briefing draws on the Raw Recording guide of the Zoom plugin, which is partner-built and published in Anthropic's knowledge-work-plugins repository. It looks at the object that an app talks to on each platform in order to receive unprocessed frames from the Zoom SDK.

On Windows that object is the helper returned by `GetRawdataRendererHelper()`. The API is the same as on Linux, and subscription happens once the meeting has been joined. The guide's example first calls `setRawDataResolution(ZoomSDKResolution_720P)` on the helper and only then subscribes to `RAW_DATA_TYPE_VIDEO`.

A macOS app written in Swift calls `ZoomSDK.shared().getRawDataController()`. The controller's `subscribeVideoRawData(forUser: userId)` delivers YUV frames. Its `subscribeAudioRawData` delivers PCM audio, which is read with `getBuffer()` and `getBufferLen()`.

Both mobile examples use a `ZoomVideoSDKVideoCanvas` and a delegate, an object that receives each frame. On iOS, where access is more limited than on desktop, the frame arrives as a `CVPixelBuffer`:

```swift
let canvas = ZoomVideoSDKVideoCanvas()
canvas.delegate = self

func onRawDataFrameReceived(_ pixelBuffer: CVPixelBuffer) {
    // Process video frame
}
```

Android delivers a YUV frame as `ZoomVideoSDKVideoRawData`:

```kotlin
val canvas = ZoomVideoSDKVideoCanvas(context)
canvas.setDelegate(object : ZoomVideoSDKRawDataPipeDelegate {
    override fun onRawDataFrameReceived(rawData: ZoomVideoSDKVideoRawData) {
        // Process YUV frame
    }
})
```

The guide calls this frame processing performance-intensive on mobile. For iOS it lists higher battery use and a possible effect on app performance, and it advises against long recordings. For Android it repeats the battery and performance concerns and proposes that mobile apps consider cloud recording instead.